**Everyone in our MCP group agrees the charter needs an update. I figured group agreement was enough to change it. Is it?**

It isn't. SEP-2149 (Final, created 2025-01-15), the governance proposal for Model Context Protocol groups, sets two requirements for amending a charter, the document that records a group's mission, scope, leadership and work. The change must be proposed by a Lead or Facilitator, or by a Core Maintainer. It must then be approved by Core Maintainers.

The rule is identical for Working Groups and Interest Groups. If you are a regular participant with a change in mind, bring it to your group's Lead or Facilitator, or to a Core Maintainer, since those are the roles that can put an amendment forward.